A consultant switches on a client's VPN in the middle of a coding task that he is following from his tablet. The connection stalls, and a few minutes later it drops with a message about a refusal. He wonders whether to blame the VPN.

He is using Remote Control, which connects a Claude Code session on his laptop to claude.ai/code or the Claude mobile app. After a VPN or network change, something between the machine and Anthropic's servers can start answering with HTTP 403. Once an interactive session is connected, Claude Code keeps retrying through these refusals for up to three minutes.

If the refusals last longer than that, Claude Code disconnects. The disconnect reason names what refused: either a network edge, or a proxy, VPN, or firewall on his own network. Reading that reason tells him where to look first.